"Make three versions of this," Priya nearly types, having attached a scan of a product setup page. She leads customer support and wants copies for beginners, regular users and technicians, but she wonders what else Claude needs from her.

Adapting one page into several versions with Claude Opus 5.5 in Claude Cowork takes three pieces of context:

1. The page itself, as a photo, scan or PDF.
2. The standards or learning objectives that the materials should map to.
3. Rules for each version, written in the prompt: how many versions, what changes and what stays the same.

Priya has the first piece. She adds a file listing what every reader should be able to do afterward, then writes: "Three versions. Same steps and same objectives in all. Change the vocabulary and sentence length for each audience."